**Pointing the follow-up request at the waiting code**

Paused code lives in one specific container, and the follow-up request has to say which. When Claude's script stops for a tool result during programmatic tool calling (code execution version `code_execution_20260120` or later), the Claude API response includes this:

```json
"container": { "id": "container_xyz789", "expires_at": "2026-01-20T14:30:00Z" }
```

Leave that `id` off the next request while programmatic calls are pending, and the request is rejected. Python SDK users send it by adding `container="container_xyz789"` to their `client.messages.create` call, so that the same container is reused.